Environment variables in the self-hosted Claude Managed Agents Compose stack should not be used for settings that belong in the settings file, `compose.config.yaml`. The exception is a case where a documentation page tells you to set such a variable. The risk is concrete: when the file depends on the setting in question, `docker compose up` can fail, and the server is left down.